**Q: What are the basic management calls for Managed Agents deployments in the TypeScript SDK? I can't find `delete`.**

`client.beta.deployments` in the Anthropic TypeScript SDK lists no delete method, though it does have `archive`. These five methods cover the basic management of beta Managed Agents deployments:

```ts
// POST /v1/deployments
client.beta.deployments.create({ ...params })
// GET /v1/deployments
client.beta.deployments.list({ ...params })
// GET /v1/deployments/{deployment_id}
client.beta.deployments.retrieve(deploymentID, { ...params })
// POST /v1/deployments/{deployment_id}
client.beta.deployments.update(deploymentID, { ...params })
// POST /v1/deployments/{deployment_id}/archive
client.beta.deployments.archive(deploymentID, { ...params })
```

`list` returns `BetaManagedAgentsDeploymentsPageCursor`. The other four, `create`, `retrieve`, `update` and `archive`, each return a `BetaManagedAgentsDeployment`. An update is sent as a POST to the deployment's own path.